**Q: What's the query for listing existing rollup rules in TRES Finance, and how do I filter by status?**

The tres-rollup-rules skill in the TRES Finance plugin for Claude Code uses the GraphQL query `subTransactionRollupRule`. A rollup rule consolidates repetitive sub-transactions into one entry per day or month, and this query returns the rules along with a `totalCount`:

```graphql
query ListRollupRules($limit: Int, $offset: Int, $status_In: [String]) {
  subTransactionRollupRule(limit: $limit, offset: $offset, status_In: $status_In) {
    totalCount
    results { id name interval startDate endDate nextActivationDate status rule }
  }
}
```

The skill starts with the variables `{"limit": 50, "offset": 0}` and paginates when `totalCount` exceeds 50. To filter, add `status_In`, keeping in mind that status values are title-case, as in `status_In: ["Active"]`.